Say a Claude-powered app has been through five rounds of `/claude-api hillclimb` when the rubric for one feature turns out to be wrong and gets corrected. Carrying on as if those five results were untouched would skip a required decision. With the re-grade of everything complete and the shift put in numbers, the user takes part in choosing whether the earlier work still counts. That decision on the existing rounds closes out the handling of mid-run grader drift.